With the browser use tool in the Claude API, the browser belongs to the developer's side. The application controls a browser and drives it, and it returns either screenshots or page state to Claude. Claude's part is to issue the calls, such as clicks, typing and page-aware member tools like `read_page`. A developer adopting browser use should therefore plan for an application that operates the browser and reports results back.